**Asking a question about a large document while caching the document**

When one Claude API request holds a long text to be stored for reuse plus a short question, the two go in separate text blocks of a single user message. Place the long text ahead of the question, mark it with `cache_control`, and leave the question unmarked. The Claude Cookbook's August 14, 2024 prompt caching tutorial used this layout as its single-turn example, with the Python SDK and `claude-sonnet-4-5`.

```python
# client = anthropic.Anthropic(); book_content is the book's text
document = {
    "type": "text",
    "text": "<book>" + book_content + "</book>",
    "cache_control": {"type": "ephemeral"},
}
question = {"type": "text", "text": "What is the title of this book? Only output the title."}

response = client.messages.create(
    model="claude-sonnet-4-5",
    max_tokens=300,
    messages=[{"role": "user", "content": [document, question]}],
)
```